**`product` values in Claude API organization analytics**

The `product` field on the Claude API's beta organization analytics rows names the product that produced the activity. Its values are the canonical Cost & Usage product names: `chat`, `claude_code`, `cowork`, `office_agent` and `chat_cowork_unified` (Chat and Cowork unified). For an `office_agent` row, the per-surface breakdown is in its `office_metrics`. Individual endpoints use subsets: `/plugins`, for example, returns only `cowork`, `claude_code` and `chat_cowork_unified`. The field appears only when the request grouped by `product`.